**New install or running stack: how the state of an MCP tunnel changes its Helm forward proxy setup**

The same HTTP forward proxy is added differently to a Claude Enterprise MCP tunnel depending on whether the Helm release is already running. Three things change, and one stays the same.

*Timing.* A new install handles the forward proxy before the Helm setup starts, and the step that sets `HTTPS_PROXY` is skipped while `values.yaml` is unwritten. A running stack has that file, so you edit it.

*Argo CD.* On a running stack managed by Argo CD, automated sync is turned off until you verify the result.

*Where the egress policy allows the proxy.* This applies only to releases that use the chart's egress policy, and the others leave `networkPolicy` out. A new install puts the proxy's port and IP ranges under `anthropic`:

```yaml
networkPolicy:
  egress:
    enabled: true
    anthropic: {port: 3128, cidrs: [10.20.0.15/32]}
    mcpServers:
      - {labels: {app: docs-mcp}, namespace: docs, port: 8080}
      - {cidr: 10.0.12.7/32, port: 9000}
```

A running stack has old pods, and a new `anthropic` value can cut their connections. That value therefore waits for a second egress policy change. In the meantime, the proxy is listed under `mcpServers` by `cidr` and `port`, such as `{cidr: 10.20.0.15/32, port: 3128}`.

*What doesn't change.* The first `mcpServers` entry ends the default rule that allows pods in the release's namespace. Every MCP server needs its own entry, including servers in that namespace. This deserves care on a running stack with an empty list, where the proxy's entry would be the first one and would end the default rule, so add the servers' entries in the same edit.